# Design note: what a corporate launcher owes Claude Code in Claude Desktop on 3P

When an organization's corporate launcher (its own program for starting Claude Code) starts a Code session for Claude Desktop on 3P, responsibility is split. Claude Desktop's configuration still decides the provider and endpoint. Authentication moves to the launcher, because Claude Desktop passes neither an inference credential nor `inferenceCustomHeaders` to Claude Code in this mode.

**Credential.** The launcher sets one in Claude Code's environment: `ANTHROPIC_AUTH_TOKEN` for a gateway, for example, or the variable that the provider's credential uses.

**Address.** It forwards the `ANTHROPIC_BASE_URL` that it receives, or substitutes the gateway's address.

**Remaining environment.** It forwards the other variables as well. Dropping them has two effects: some "Always applied" keys never reach Claude Code, and some Claude Code features that those variables turn off stay on.

**Engine.** It runs the Claude Code engine at the path that Claude Desktop passes, as the launcher contract requires, and not another copy.

**Version runs on SSH hosts.** Claude Desktop's remote server also calls the launcher with the engine's path and `--version`, under a time limit, when the engine is placed on the host or checked there. This run gets none of the session variables, `ANTHROPIC_BASE_URL` included, so the launcher has to tolerate their absence, run that path with `--version`, and exit with Claude Code's status.

**Acceptance test.** Only a message sent in a Code session proves the credential. A session with no credential still starts, and then every reply fails with a message that Claude Code has no working credentials. The connection test proves nothing here: like the Claude tab and session titles, it bypasses the launcher and uses the credential in Claude Desktop's configuration.